A static credential has to be created, has to be rotated, and can leak. Anthropic's answer on the Claude Platform is to issue a credential only when a request is made, with a limited scope and a short lifetime, so that no static Anthropic credential exists for the workload. This replacement for static API keys is Workload Identity Federation (WIF), generally available as of June 17, 2026.